**Q: I ran the Claude Security plugin in Claude Code twice on the exact same commit and got different findings. Both reports were short, too. Is something broken?**

Nothing is broken. Scans are nondeterministic, which means two scans of the same code can surface different findings. For that reason, run scans regularly instead of relying on a single run.

The short reports are by design. A finding appears in the report only after independent verifier agents have analyzed it, and that step keeps reports short and worth reading. The same independent verification applies at each scan effort level, `low`, `medium`, and `high`, where scan effort is the setting for how deep a scan goes.